For a recipe-scaling app, a developer wants tests that fake Claude's replies with `respx`. He knows that the Anthropic Python SDK sends requests with `httpx2`, a fork of `httpx`, and that `httpx2.alias_httpx()` makes `import httpx` resolve to `httpx2` so such tools can see them. He puts the call in `conftest.py`, and the mocks still catch nothing.

Timing is the problem. The call must happen before anything imports `httpx`, and the `pytest` plugins for `respx` and `pytest-httpx` import it ahead of `conftest.py`. The solution is a module of his own, here named `alias_first.py`:

```python
import httpx2

httpx2.alias_httpx()
```

He then has `pytest` load that module first with the `-p` flag:

```bash
python -m pytest -p alias_first
```

The general form is `python -m pytest -p <module>`.